Claude Opus 4.6 (`claude-opus-4-6`) supports two thinking modes in the Claude API: adaptive thinking and legacy manual extended thinking. Only the adaptive one interleaves on this model. Interleaved thinking means thinking between tool calls and reasoning about each tool result before the next step. A Claude Opus 4.6 request with `thinking: {"type": "adaptive"}` gets that capability, while a request with `thinking: {"type": "enabled"}` and a `budget_tokens` value does not.